A security lead at a publishing house is asked to issue a credential for a nightly reporting job. The job only reads the labels defined for the company's Claude projects, and she wants to know precisely what kind of key to hand over.

The job calls List Project Tag Values in the Claude Admin API, which returns the values on a project tag key's list. The credential it accepts is an organization-level Admin API key carrying the `read:project_tags` scope. Both parts count: the key is an Admin API key at the organization level, and it has that scope.

In a curl request, the key goes in the authorization header:

```bash
-H "Authorization: Bearer $ANTHROPIC_API_KEY"
```

The job must also send `anthropic-beta: ce-project-tags-2026-10-09`, since the Admin API for project tags is in beta for eligible Claude Enterprise organizations.